**Q: Reviewing a colleague's eval with `baseline`, `v1`, `v2` and `v3` in the claude-api skill's full viewer. The Summary scores look plausible. Anything hidden in that table I should inspect?**

Click the rows. When an eval has more than one variant, each non-baseline row of the Summary table opens a diff drawer, a panel that should contain a diff and a rationale for that variant. Open the drawers for `v1`, `v2` and `v3` one by one, since a good drawer on one row tells you nothing about the others.

An empty drawer means that variant's `change.md` / `change.patch` files are missing. Ask your colleague to supply them for that variant, then rebuild `report.html` and click the row again.